**You hold an `slch_` ID and want the applied values in Python**

With the Claude Tag ID of a Slack channel in hand, one Python SDK call returns what applies there once channel, workspace and Slack default levels are combined. Pass the ID positionally, ask for inherited values by keyword, and read `channel.settings`:

```python
client = anthropic.Anthropic()
channel_id = "slch_011CZkZmRt4vNq8sHbYw2KdX"

channel = client.beta.organization.claude_tag.slack_channels.retrieve(
    channel_id,
    include_inherited=True,
)
applied_instructions = channel.settings.instructions
```

The method is `retrieve` on `slack_channels`. It needs an Enterprise Admin API key scoped to `read:claude_tag`, and the Claude Tag API is in beta for Claude Enterprise only.